**Which kinds of attachment leave a Claude Tag Bundle editable over the API? Ours is on a group DM and in the Slack defaults.**

Both of yours are fine. The Claude Tag API, a beta for Claude Enterprise organizations only, can change a Bundle that is attached to any of these:

* Channels
* Group direct messages
* Workspaces
* Your Slack defaults, which are Claude Tag's **Slack** page in claude.ai

A channel rule, which applies the Bundle to channels by name, doesn't block changes either. Most attachments outside this set are unsupported, for example one to a project or to an Enterprise Grid as a whole, and they make most content changes fail with `400` and `bundle_attachment_not_supported`.